**Pre-run audit of a Claude eval**

A pre-run audit is a check of an eval's machinery, done before the first paid call. An eval for a Claude-powered app consists of input examples, a runner that sends each input through the app, and a grader that scores each output. The audit examines the runner and the grader once they are built. It takes minutes and catches most wiring bugs before they cost a full pass over the input set.